**A conversation about where `search_result` blocks can go on Claude Platform**

Priya was building a recipe assistant that had to attribute its answers to her company's articles. She had read that a `search_result` block holds citable text with a `source` and a `title`, and she asked Tom whether she needed to write a tool to deliver those blocks.

Tom asked when the articles were retrieved. Priya said that her search cluster ran first and handed the application its top hits, and that repeat questions were answered from a cache of earlier hits.

"Then you already have the content," Tom said. "In the Messages API you can put the `search_result` blocks right in the user message's `content` array as top-level content. You define no tool, and no tool call takes place. Pre-fetched hits and cached hits both fit, and so would hits from an outside search service."

Priya asked what the tool route was for. Tom explained that a custom tool returning search results is the choice when content should be fetched at runtime, during the conversation.

She mentioned that part of her indexing pipeline was unfinished. Tom said the user-message form helps there too, because it is useful for testing and development: she could type a few results by hand, set `"citations": {"enabled": true}` on all of them, and exercise her citation code immediately.

Her last question concerned a second project on Managed Agents. Tom told her the rules differ. Managed Agents accepts `search_result` blocks only in tool results, so top-level blocks are not an option there. Each block needs `citations.enabled` set to `true`, and `agent.message` events don't include citations.